Anthropic's lever ordering for the Claude Platform tells a developer which cost control to attempt before which. Fifteen levers appear in it: (1) prompt caching, (2) the 1-hour cache duration, (3) input trimming, (4) tool search, (5) data files through code execution, (6) the Batch API, (7) a prompt audit against the current model, (8) upgrading the model, (9) lower effort, (10) re-running failures, (11) asking for shorter answers, (12) raising `max_tokens`, (13) the advisor, (14) the orchestrator and (15) fast mode.